Where are the decisions about deploying Claude Opus 5 recorded? No second document has to be tracked down after reading about the model's safety evaluations, because one publication holds both. Claude Opus 5 was released on July 24, 2026 and is still available as a legacy model. Its deployment decisions and its safety evaluations appear together in the Claude Opus 5 system card, hosted on Anthropic's site at https://www.anthropic.com/claude-opus-5-system-card.